**Do I need to sanitize only successful tool output, or error messages too? Using async tools with Claude.**

Both, whenever the error quotes the output. On the Claude Messages API, async tools let your application send a slow call's `tool_result` after the work finishes, and the real output in it is untrusted text. Say where it came from, replace `<` with `&lt;`, and replace `>` with `&gt;`. Anthropic's Python loop does it like this:

```python
return f"Output of the tests of {package}:\n" + output.replace("<", "&lt;").replace(">", "&gt;")
```

For the `api` package, the result starts with "Output of the tests of api:". That label also repeats what identifies the work, which can help Claude tell calls apart. Apply the same label and escaping to a failure message that includes the output.